For its internal cost reports, a translation agency wants to log how much of each glossary-building job's token allowance went unused. The developer prints `response.usage` from the Python SDK after a run on `claude-opus-5-6`, searches for a leftover figure, and finds none.

That absence is expected with task budgets (beta, header `task-budgets-2026-03-13`). The countdown of remaining tokens is visible only to the model. API responses carry no remaining-budget field, the `usage` object holds no `task_budget` information, and the SDK has no accessor for it. To track spend on the client, the developer sums token usage across all the requests in the loop and logs that. When carrying a budget across compaction, the developer can pass a self-computed figure forward in `task_budget.remaining`. A client-side count might differ from Claude's own when the full history is resent on every request.